One mistyped letter in a hostname kept a florist chain's order-lookup assistant offline. The developer has fixed `TUNNEL_DOMAIN` in Docker Compose and wonders whether she must now audit the company's other connections too.

For a Claude Enterprise MCP tunnel, two cleanup steps depend on a second tunnel: comparing certificate authority (CA) fingerprints, and revoking credentials on that wrong tunnel. They are needed only if at least one of these is true:

- The install, or a host added to it, used the other tunnel's ID or tokens.
- Setup ran for the other tunnel.
- The other tunnel lists the CA.

If none holds for her typo, she skips both steps. She still has an Owner revoke each setup token that she got for the correct tunnel, because that step is always done. A research preview tunnel needs release 3.0.0 or later for these instructions.